**From a new session to execution in a self-hosted sandbox**

Creating a session in a self-hosted environment on the Claude API puts an entry in that environment's queue, and so does sending new messages to a session that has long been dormant. An environment worker finds the entry by polling and then executes it in a self-hosted sandbox. Such an entry is called a work item, returned as a `BetaSelfHostedWork` object by the beta Poll for Work endpoint. Developers need not poll by hand, because the pre-built environment worker shipped in the SDKs and CLI makes those calls.